An operations manager at a call center runs several automated phone agents in Synthflow, a service for building AI voice agents that make and take calls. In one morning he needs to adjust an agent, tidy its reference material, look over yesterday's calls and test a change, and he would like to do all of it from his AI assistant.

According to its listing in the Claude marketplace, the Synthflow connector brings a user's Synthflow workspace into the assistant. The listing names five kinds of work that can be done from there: creating and configuring voice agents; managing their actions; organizing knowledge bases, phone numbers and contacts; reviewing calls and analytics; and running agent simulations. Each of the manager's four chores falls under one of these. He can add the connector through the "Add to Claude" link on the listing.